Pre-research, respondent recruitment, data collection, analysis and reporting make up the workflow of qualitative market researchers, who look for the "why's" behind business and consumer behavior. Streamlining all of that work, while keeping data privacy and security standards high, was the aim that Anthropic's case study attributes to Quillit, the Civicom product that serves these researchers using Claude.